Claude Security is a beta capability built into Claude.ai and available to Claude Enterprise accounts. It continuously watches an organization's codebases for security vulnerabilities, tracks each finding until that finding is fixed, and suggests targeted software patches. People on the team review those patches and apply them. The feature exists because most engineering teams do not have the reviewer-hours or the skills to identify sophisticated vulnerabilities across every change, and because many issues are easy to miss without a security-focused mindset.